Seeing which rate limits a particular workspace has in the Claude API takes one read request. The caller places the workspace's ID in the path and sends a `GET` to the `rate_limits` resource beneath that workspace:

```
GET /v1/organizations/workspaces/{workspace_id}/rate_limits
```

This call is named List Workspace Rate Limits. Changing overrides is the job of a separate endpoint, Set Workspace Rate Limits, which uses `POST`.